Simply reading a patent infringement triage may factor into willfulness. That caution appears where Claude is told to lay out the damages posture for a utility patent, a step that also takes in pre-suit notice, marking, and the question of lost profits versus a reasonable royalty under the Georgia-Pacific factors. For more on willfulness, readers are referred to the note in the FTO (freedom-to-operate) skill. Both skills belong to Anthropic's ip-legal plugin in claude-for-legal, and the warning comes from infringement-triage.